The infrastructure lead at a sheet music store wants to stop never-expiring keys from calling Claude on AWS, while developers keep their 12-hour ones. He has the actions listed but is unsure how to fill in the rest.

These keys are Amazon Bedrock bearer tokens, which come in short-term and long-term types. A policy that blocks the long-term type has one Deny statement per endpoint. Every statement sets `Resource` to `*` and adds a `StringEquals` condition that requires the endpoint's condition key to equal `LONG_TERM`:

| Action denied | Key that must equal `LONG_TERM` |
| --- | --- |
| `bedrock-mantle:CallWithBearerToken` | `bedrock-mantle:bearerTokenType` |
| `bedrock:CallWithBearerToken` | `bedrock:bearerTokenType` |

The first row covers `bedrock-mantle`, the endpoint of Claude in Amazon Bedrock, and the second covers `bedrock-runtime`.

This policy governs use only. People can still generate long-term tokens, and controlling generation takes different policies, which the Amazon Bedrock User Guide describes.